**Our IP allowlist has been on for an hour and the Claude API calls from our web app all work. Can I consider the rollout done?**

Not yet, because an hour of traffic won't include your infrequent jobs. With IP allowlisting (beta), a network you forgot shows up as 403 `permission_error` responses. The Messages API, for instance, returns the message `Your IP address isn't in this organization's allowed range.` A job scheduled once a day or once a week hits that error only when it next runs, so keep monitoring until those have run too. Add each missed address you find.

For a Claude Enterprise organization there is one more check: have users on every network confirm that Claude still opens for them.